Programmatic tool calling lets code running in the Claude API's code execution sandbox call tools, and each tool's definition states which callers are permitted. The array holding that list is `allowed_callers`. Computer use and browser use toolsets (`computer_toolset_20260801`, `browser_toolset_20260801`) can't be opened to sandbox code this way, because `["direct"]` is the only value they accept and a code execution caller is rejected with an `invalid_request_error`. Neither the wait tool nor `mcp_toolset` supports the property at all, while every other tool does.